**Q: We buy through AWS. Are "Claude Platform on AWS" and Amazon Bedrock equivalent for Managed Agents multiagent orchestration?**

They aren't. Multiagent orchestration in Claude Managed Agents is in beta, under the beta header `managed-agents-2026-04-01`, on four platforms: the Claude API, Claude Platform on AWS, Claude Models on Google Cloud (Anthropic managed) and Amazon Bedrock. Bedrock is the one with restrictions. There, the agent's `multiagent` block accepts just the `coordinator` type; the `multiagent_20261001` type, which lets one agent combine subagents, dynamic workflows and an advisor, is unavailable, and so are advisor models. If your design depends on either of those, plan for Claude Platform on AWS or one of the other two platforms.